`open_telemetry=False` turns off OpenTelemetry spans for one Anthropic Python SDK client, which helps when another library already traces the SDK and one of the two should be disabled. Check first that the duplicate is real: a request's SDK span and its Claude API span carry the same name, so one request can appear twice. The span kind or `service.name` tells those two apart.

```python
from anthropic import Anthropic

quiet_client = Anthropic(open_telemetry=False)
```